**Q: My remote MCP server is listed in the Claude connector directory. Can I see whether errors got worse yesterday versus the whole month?**

Yes. Open your published server in the developer portal at claude.ai/directory/manage and look at the error breakdown table, which splits errors into 1-day, 7-day, and 30-day windows. For each window you get total calls, the overall error rate, tool error rate versus request error rate, HTTP 4xx and 5xx rates, and the top error types.

These metrics are in beta. They're computed daily and can lag by up to 24 hours, so an incident from this morning may not show yet. A window with fewer than 5 calls is left out. Error rates come from Anthropic's HTTP connector proxy, so servers reached only over the legacy WebSocket transport have none.